The Decision & Notification subskill, second stage of the Prior Authorization Review Skill in the anthropics/healthcare GitHub repository, begins by loading the assessment produced by Subskill 1, Intake & Assessment. It then confirms the recommendation or allows it to be overridden. An approved request receives an authorization number, while a denied one receives a denial rationale. The subskill also creates the provider notification letter and documents a complete audit trail. The skill's README says the payer organization remains fully responsible for all final authorization decisions.